A game developer named Tomasz spends whole afternoons with Claude Code reworking an inventory system. Short requests go fine, but he is unsure how to keep things on course when the work stretches over hours, and he would like some training on that topic.

The lesson to look for is "Steering long sessions", part of the Claude Academy course "Claude Code in action". It belongs to the course section called "Steer the work", which is listed first among the four teaching sections. That section contains only this one lesson, so Tomasz finishes "Steer the work" as soon as he has completed it. To get there, he opens "Claude Code in action" in Claude Academy and picks "Steering long sessions" under the "Steer the work" heading.